**I'm laying out my first Zoom immersive app. Do images, participant videos and webviews each get their own stacking order, so a webview is always above a video?**

No, they share one. In the Zoom Apps SDK Layers API, participants, images and webviews all live in the same z-index space and can overlap, and whichever element has the higher `zIndex` value renders on top. The stacking comes from the numbers you pass.

The Layers API reference in the Zoom plugin (anthropics/knowledge-work-plugins) lays out this arrangement:

```
zIndex: 2+  ─  WebViews, interactive overlays (top)
zIndex: 1   ─  Participant videos
zIndex: 0   ─  Background images (bottom)
```

Under that scheme, background images sit at 0, participant videos at 1, and WebViews and interactive overlays at 2 or higher.